A technical writer named Owen maintains a Claude Code plugin that turns diffs into changelog entries. His test needs reference material that Claude can open, and it already sits in a folder called `resources/`. Copying its text into every prompt has made the prompts long.

Since each `claude plugin eval` run (Claude Code v2.1.269 or later) starts in an empty workspace, Owen has to declare the folder. In the `case.yaml` beside the case's `prompt.md`, `context.add_dirs` lists fixture directories that Claude can read during the run. This file lets Claude read `resources/` and also seeds the workspace from a Bash script:

```yaml
schema_version: "1.1"
name: changelog-from-diff
tags: [smoke]
context:
  scaffold_script: fixture.sh
  add_dirs: [resources]
```

`fixture.sh` executes only with `--scaffold`, as Owen and outside the agent's sandbox, so that flag is for suites he or his organization wrote.